A partnerships lead at a consumer app proposes passing user data to an outside company for training a model, without telling users. Product counsel wants to know whether US regulators have acted on anything like this.

The currency watch in Anthropic's claude-for-legal product-legal plugin, which tracks product and consumer protection law likely to have changed since model training, lists a case under its heading on FTC §5 and dark patterns. It is FTC v. Humor Rainbow/OkCupid, from March 2026, which the file describes as treating undisclosed training-data sharing as a §5 violation. That lack of disclosure matches the proposal on counsel's desk. The file was last verified on 2026-05-10 and says to verify each entry once it is more than 90 days old, so counsel checks that date before citing the case.